An engineer on Noah's platform team describes an odd failure from a machine pinned to Claude Code v2.1.230. He held the talk key, the footer looked normal, he spoke a full paragraph, and only after letting go did he see `Voice connection failed`.

The version matters here. When a server refuses the connection used by voice dictation, Claude Code normally shows `Voice stream error: WebSocket upgrade rejected with HTTP <status>`. Native builds of v2.1.229 through v2.1.231 didn't show that message. Claude Code kept recording, the hold-mode footer continued to read `listening…`, and `Voice connection failed` was reported once recording stopped.

On those builds, then, the message could stand for a refusal. Noah can also try the fixes for a rejected connection: run `/login` to refresh the sign-in, and check for a VPN or proxy on the network path.